**Q:** We set up Inference hooks a good while ago. Do they also look at tool calls before those run, or just prompts?

**A:** See `validate_tool_calls` on the `inference_hooks_config_updated` activity in the Claude Compliance API feed (`GET /v1/compliance/activities`). When it is on, tool calls that the model requests are also sent to your organization's endpoint before they run, and the endpoint's verdict is applied as it is for prompts.

`null` means that tool calls are not validated. Either nothing has been saved for the setting, as in a configuration created before it became available, or it is not yet available to the organization. A configuration created once the setting is available starts with it on by default. Tool calls are also not sent when `validate_prompts` is off.